**Working backward from a `get_weather` call**

The final content block in this Claude API example asks for San Francisco's weather:

```json
{
  "type": "tool_use",
  "id": "toolu_01XYZ789",
  "name": "get_weather",
  "input": { "location": "San Francisco", "unit": "fahrenheit" }
}
```

Four blocks precede it. Just before is a short text block, and before that a `tool_search_tool_result` naming `get_weather`. That result answers a `server_tool_use` search for `weather`, which follows the opening text. `stop_reason` is `"tool_use"`. The feature behind this sequence is the tool search tool, supported on Claude 4.5 and later models.